A full Process Design Document in markdown can be produced for an Automation Anywhere Process using nothing but its saved code, according to a Claude marketplace listing. The write-up extends to everything the Process calls, and it includes the flow along with each decision. This is the role of `explain`, a skill in the Automation Anywhere Code plugin.